**Q: This is driving me a bit crazy. My agent's definition clearly lists `web_search`, nothing errors, and yet it never searches. We run self-hosted Claude Managed Agents on Bedrock. What did I break?**

Probably nothing: this matches how an unsupported web tool behaves. The `bedrock` inference provider supports neither `web_search` nor `web_fetch`. Whenever the provider, or the format of your model gateway, doesn't support one of these tools, the agent runs without it. No error appears, and the tool stays listed in the agent's definition, so the definition can't tell you whether the tool is usable.

To get those agents onto the web, supply access through a custom tool or an MCP server. Custom tools and MCP tools are both available with every inference provider, including `bedrock`.